**Decision guide: server-side or client-side fallbacks in the Anthropic Ruby SDK**

The Anthropic Ruby SDK has two fallback mechanisms, and the choice depends on the API provider that a Ruby application calls.

*If the provider supports server-side fallbacks:* use them. Support for server-side fallbacks on refusal was added in version 1.47.0 (2026-06-09). A default option for server-side fallbacks followed in 1.59.0 (2026-07-24).

*If the provider does not support them:* use the client-side fallbacks middleware, which version 1.54.0 (2026-07-01) added for exactly those providers. Its fallback credit token types were expanded in 1.59.0.

*If you need HTTP middleware in general:* the client gained it earlier, in 1.49.0 (2026-06-18). Version 1.49.0 alone is too old for the fallbacks middleware. It did add the `code_execution_20260120` tool, and 1.51.0 (2026-06-29) added the 20260318 web fetch tool, so any upgrade to 1.54.0 passes both releases.

The platform connection has its own version requirements, all earlier than either fallback mechanism:

| Platform need | Version | Date |
|---|---|---|
| Vertex EU region | 1.33.0 | 2026-04-10 |
| AWS SSO (single sign-on) config resolution | 1.39.0 | 2026-05-06 |
| AWS client for Claude Platform on AWS | 1.40.0 | 2026-05-11 |

Confirm first whether your provider supports server-side fallbacks, then take 1.47.0 or 1.54.0 as the minimum, or 1.59.0 when the later additions matter.